A lab budgeting for a second year of Claude should not assume that $0 Standard seats and $15 per month Premium seats will continue. Those discounted prices on the Claude Team plan for scientists cover the first 12 months after signing up. At that point each seat renews at the price the plan carries then. Workspace admins receive a notice from Anthropic ahead of the change.